Clearing chat history in Word does not erase a conversation everywhere. It wipes the copy stored in the browser, while the messages and attached files that Anthropic keeps stay as they are. Anthropic has those items because, for a user signed in with a Claude account on a direct connection to Anthropic, each conversation is transmitted together with attachments and the document content Claude has read. That data flow is part of how the Claude for Word add-in operates.